Jonas builds internal tools for a catering business. Staff already ask Claude about orders through his server, but typed replies are clumsy when someone needs to pick a client from a long list, confirm a cancellation, or watch a delivery's progress change.

The `build-mcp-app` skill of the MCP Server Dev plugin, from the Claude plugin marketplace, adds interactive UI to an MCP (Model Context Protocol) server. Its range includes form widgets, searchable pickers, confirmation dialogs, charts, and live-updating status displays. These are rendered directly in chat via sandboxed iframes. For Jonas, a searchable picker fits the client list, a confirmation dialog fits cancellations, and a live-updating status display fits deliveries. He invokes the skill with:

```
/mcp-server-dev:build-mcp-app
```